**The parts of Enterprise Frontier Safeguards**

Enterprise Frontier Safeguards gives eligible organizations Zero Data Retention (ZDR) when they use Claude's most capable models, and it is a Messages API feature. Sealed Safety Data, the encrypted copies of prompts and responses, is written to storage the organization owns. Anthropic Human Review is always off, which leaves the review of cases flagged by automated safety monitoring to the organization's own team. The Safety Cases API supports that work by letting the organization's tools list Safety Cases, read their flagged messages and send the team's response.